**Q: How do I see all my matters in the regulatory-legal plugin?**

Run the `list` subcommand of the matter-workspace skill, which is part of the regulatory-legal plugin in the anthropics/claude-for-legal repository:

```
/regulatory-legal:matter-workspace list
```

A matter workspace is a folder that holds one client's or engagement's context. The skill instructs Claude to enumerate `matters/*/matter.md` and to get each matter's status from the file's front-matter or first few lines. Claude is then told to print a table with these columns:

```
| Slug | Client | Matter type | Status | Opened | Active |
```

The currently active matter is marked with `*`. If any closed matters exist in `_archived/*`, they appear under a separate "Archived" heading.